**Printing a reply when someone types a mod's slash command**

Typing `/tally` with the example Claude Code mod `first-mod` loaded prints a transcript line like `first-mod: Claude has made 2 tool calls since this mod loaded`. The `first-mod:` prefix is the plugin's name, which Claude Code inserts itself. The remainder is the `text` that the mod's event handler returns as its own answer, without passing the event on through `next`. That handler is registered for the `command.run` event. Mods require Claude Code v2.1.287 or later.

```javascript
on('command.run', { command: 'tally' }, async () => {
  return { text: '...' }
})
```